An IT administrator at a university looks after a mix of old and new MCP servers and AI clients. One department wants to start publishing packaged agent instructions from its server, and he asks whether everything else must be upgraded the same week.

It does not have to be. SEP-2640, the MCP Skills Extension proposal (created 2026-04-23), is backward compatible in both directions. It exposes the files of a skill, a directory with a `SKILL.md`, as MCP resources, conventionally under the `skill://` URI scheme.

A server that does not implement the extension simply exposes no `skill://` resources, and existing clients are unaffected. A client that does not implement it sees `skill://` resources as ordinary resources, which is what they are, and a client that predates the extension never issues `skills/list` or `skills/get`. The department can adopt the extension while the other servers and clients stay as they are.